**Q: Output tokens are eating my Claude API budget. What can I actually control?**

The Claude Cookbook guide "Cost Optimization on the Claude API", published August 9, 2026, names three levers for output tokens:

1. **Cap runaway responses with `max_tokens`.** This is a hard ceiling on the tokens generated in one response, and it works as a backstop.
2. **Shrink normal responses through the prompt.** Specify the exact shape that the output should take, ideally with an example.
3. **Register a stop-sequence sentinel.** A sentinel is a marker string that Claude is told to emit when it can't proceed. Registered as a stop sequence, it ends generation early.

Each lever covers a different case: the occasional runaway job, the everyday response, and the request where the right answer is to bail out.